Claude Managed Agents is the hosted-runtime option named in the README of anthropics/cwc-long-running-agents, Anthropic's repository of example harness primitives for long-running Claude agents. With it, Anthropic hosts the loop, the sandbox and the scheduling, so users don't run any of those parts themselves. It appears as "Hosted runtime" among the README's next-layer patterns.